Zoom Realtime Media Streams, abbreviated RTMS, has 5 data types according to the RTMS quickstart in the Zoom plugin of Anthropic's knowledge-work-plugins repository. They are audio, video, transcript, chat and screen share. The quickstart lists them in its next steps, where it points readers to the Media Types reference, `media-types.md`, for coverage of all 5.